**Checking or processing Claude's output before the next step**

An application built on the Claude API sometimes needs to validate or process what Claude returned before the work continues. Splitting the job into separate, sequential requests creates a gap after each one, and the developer can choose to use that gap for processing that involves no large language model (LLM). The pattern that offers these optional non-LLM stages between Claude tasks is the chaining workflow.